**Using more than one search method to find MCP tools**

An MCP (Model Context Protocol) host does not have to commit to a single method for finding tools when the model calls its `search_tools` meta-tool. It can score candidates across a keyword ranking and an embedding ranking together. It can also pick one strategy for some use cases or queries and a different strategy for others. Mixing approaches in either way is the hybrid discovery strategy for progressive discovery.